`marketplace-apps.md`, the Zoom Marketplace API reference bundled with the Zoom plugin for Claude in Anthropic's knowledge-work-plugins repository, carries a caution about scopes. It notes that scope names are defined per operation and frequently use granular names. Its instruction is to "Check the API Hub operation page for the exact scopes before implementation." The file's endpoint tables give method, path, summary and operation ID, and they have no column for scopes.